The mid tier's medium-effort cell was a real probe in the measured frontier-hard Claude migration, where a cell means one model tier at one effort level. On price it qualified, coming in under the cost of the incumbent, which was the higher tier at medium effort. On quality it failed the eval badly. Because a cell must also clear the quality floor to take over in the model × effort walk, the higher tier's medium-effort configuration kept its place.